**List Code Artifacts**

List Code Artifacts is one of four endpoints in the Code section of Anthropic's Compliance API. It lists the Artifacts owned by organizations under the parent organization. The request uses the GET method, and unlike the download and delete endpoints for Code Artifacts, its path contains no `{artifact_id}` placeholder.

```
GET /v1/compliance/apps/code/artifacts
```